**Retagged this morning, still wrong this afternoon**

A project moved from `Marketing` to `Growth` at 9:00 can still have its afternoon usage listed under `Marketing`, or listed with no value. That alone doesn't show that the change failed. It is the normal report timing for project tags (beta, Claude Admin API): a change may take some hours to get to reports, and reports usually fix such usage within 1 or 2 days.